**No skill version outlives a Terraform destroy**

If you are counting on an older version of a Claude Managed Agents skill to remain after a teardown, the Anthropic Terraform provider won't leave it there. Destroying the skill removes the whole version history along with the skill itself. The general exception for `terraform destroy` is deletion protection: on resources that have it and have it on, the command fails with an error. The resource type with this all-versions deletion is `anthropic_skill`.